A team maintains an older Python service that tags support tickets for a bicycle retailer using Claude. It was written before version 1.0 of the `anthropic` SDK, and references to the `httpx` library are scattered through many modules. One developer has started hunting them down by text search, with no checklist.

Two resources cover moving `httpx`-era Claude API code to the 1.0 Python SDK. One is the v1 migration guide, kept in the `anthropics/anthropic-sdk-python` repository on GitHub. The other is this command:

```
/claude-api upgrade python
```

The migration is needed because, since 1.0, `anthropic` is built on `httpx2`. Objects from the `httpx` package, such as `httpx.Timeout`, `httpx.Client`, transports and limits, are rejected or fail at request time. Modules that still import the HTTP library should write `import httpx2 as httpx`.